The release verification script for Claude Enterprise MCP tunnels loops over the chart and both images with cosign 3 or later, in bash or zsh. For each reference it checks the signature, then the provenance, and exits at the first failure. Three `Verified` lines mean you deploy by those digests. With fewer, don't deploy the release.

```bash
(
  set -- \
    --certificate-identity-regexp '^https://github\.com/anthropics/(mcp-gateway|tunnel)/\.github/workflows/publish\.yml@refs/heads/main$' \
    --certificate-oidc-issuer https://token.actions.githubusercontent.com
  for REF in \
    us-docker.pkg.dev/anthropic-public-registry/charts/tunnel@<chart-digest> \
    us-docker.pkg.dev/anthropic-public-registry/images/tunnel-gateway@<gateway-digest> \
    us-docker.pkg.dev/anthropic-public-registry/images/tunnel-client@<client-digest>
  do
    cosign verify "$@" "$REF" > /dev/null &&
      cosign verify-attestation --type slsaprovenance1 "$@" "$REF" > /dev/null &&
      echo "Verified $REF" || exit 1
  done
)
```